**Showing the Claude logo without allowing an Anthropic host**

Displaying a Claude Platform OAuth (beta) sign-in or Linked billing button doesn't require adding an Anthropic host to a Content Security Policy. The reason is that the logo is SVG markup written inside the button's own HTML. That markup sits in an anchor with the `claude-button` class, placed at the spot where the button is shown. The Linked billing version looks like this, with the logo path left out for length:

```html
<a class="claude-button" href="/claude/billing/link">
  <svg xmlns="http://www.w3.org/2000/svg" viewBox="0 0 24 24" width="20" height="20" aria-hidden="true">
    <!-- logo path, fill="#D97757" -->
  </svg>
  Link your Claude organization
</a>
```